# Troubleshooting the self-hosted Agent Proxy: sessions, health checks, and the API path

These entries cover Claude Code's self-hosted Agent Proxy, the public beta component that self-hosted runners are pointed at so that their sessions and Anthropic API calls go through it.

## Sessions don't start

Check whether the proxy is running. On a runner pointed at the proxy, sessions don't start while the proxy is stopped, and this is the expected behavior of a finished setup. A runner is exempt only if it sets this variable:

```text
SELF_HOSTED_RUNNER_SKIP_AGENT_PROXY_CHECK=1
```

## Monitoring or probes can't reach the proxy's health listener

The health listener is optional and uses port 8081. To make it reachable from monitoring or probes, set this environment variable for the proxy:

```text
SELF_HOSTED_AGENT_PROXY_HEALTH_ADDR=:8081
```

Then confirm that the proxy's inbound rules allow port 8081. Open it only to your monitoring, probes, and load balancer health checks.

## You suspect the path from the proxy to the Anthropic API

Two conditions on that path are worth verifying.

- **IP allowlisting.** When IP allowlisting is turned on, the allowlist must include the proxy's outbound address. Add it if it's missing.
- **Devices in the middle.** Nothing between the proxy and the Anthropic API may strip headers or query parameters. The requirement holds on the direct route and when traffic passes through a corporate egress proxy, so inspect each device along whichever route you use.

Also confirm that any outbound allowlist on the proxy keeps the Anthropic API on port 443.